**`claudeCode.focusView`**

`claudeCode.focusView` is an appearance setting of the Claude Code VS Code extension that hides tool calls, tool results and thinking behind expandable rows in the chat panel. It defaults to `false` and needs extension v2.1.221 or later. On v2.1.225 or later, Claude's latest to-do list stays visible while the setting is on.